# Design note: trimming the Claude Code allowlist by feature

**Goal.** Keep the firewall allowlist for Claude Code limited to the features our developers use, and switch off the matching feature wherever a switch exists.

**claude.ai connectors.** MCP connectors from claude.ai, including ones an organization administrator configures, route through `mcp-proxy.anthropic.com`. They are on by default for users authenticated with claude.ai. We don't use them, so we stop Claude Code from fetching them; either `ENABLE_CLAUDEAI_MCP_SERVERS=false` or the `disableClaudeAiConnectors` setting does this.

**Artifacts and Chrome.** When Claude opens an artifact, the CLI fetches its files from `*.frame.claudeusercontent.com`. The host matters only if the Artifact tool is available for the account, and `"enableArtifact": false` or `CLAUDE_CODE_DISABLE_ARTIFACT=1` turns the tool off and removes the requirement. `bridge.claudeusercontent.com` is a separate host, the WebSocket bridge for the Claude in Chrome extension, and stays allowed for the team using it.

**GitHub.** We keep `github.com`, from which Claude Code clones GitHub-hosted plugin marketplaces and plugins, the official Anthropic marketplace included, over HTTPS or SSH. `CLAUDE_CODE_PLUGIN_PREFER_HTTPS=1` restricts `owner/repo` clones to HTTPS. `api.github.com` is optional: blocking it means running without PR review status and auto mode's repository visibility check for `github.com` repositories.

**Telemetry.** Operational events go to `http-intake.logs.us5.datadoghq.com` only when the CLI uses the Anthropic API or an LLM gateway at `ANTHROPIC_BASE_URL`, never when it is configured for Amazon Bedrock, Google Cloud's Agent Platform, or Microsoft Foundry. We use the Anthropic API, so we disable the events with `DISABLE_TELEMETRY`; `DO_NOT_TRACK` is the alternative.

```bash
export ENABLE_CLAUDEAI_MCP_SERVERS=false
export CLAUDE_CODE_DISABLE_ARTIFACT=1
export CLAUDE_CODE_PLUGIN_PREFER_HTTPS=1
```